Every time a student on a language-tutoring site clicks "Practise", the PHP backend rebuilds the same model choice, instructions and tool list from scratch. Claude Managed Agents separates those two concerns. An agent is a reusable, versioned definition that holds `model`, `system` and `tools`. A session is one run that references an existing agent. With the PHP SDK the minimal flow has two steps, always in this order:

```php
// 1. Once, during setup
$agent = $client->beta->agents->create(
    name: 'Practice Tutor',
    model: 'claude-opus-5-6',
    system: 'You are a patient language tutor.',
);

// 2. For each run ($environment was created earlier)
$session = $client->beta->sessions->create(
    agent: $agent->id,
    environmentID: $environment->id,
);
```

A session needs an agent that already exists. The developer stores the agent ID and passes it to every later `sessions->create` call, keeping `agents->create` out of the request path.